**Will Claude see different skip results if I drop the tool runner?**

*We're moving a browser agent from the tool runner to a loop of our own. I assumed the runner had some internal way of handling calls after a failure that we can't reproduce.*

There's nothing hidden to reproduce. When a browser toolset call fails and later calls in that turn are skipped, the SDK tool runner answers each one with the same `tool_result` your loop is required to send. That answer carries `is_error`, the call's `toolset_name`, and the text `Not executed: an earlier action in this turn failed.`

Build those three into your manual loop and the skipped-call answers match the runner's. This holds in both the Anthropic Python and TypeScript SDKs, where the browser toolset is in beta.